Reg Monitor, identified by the slug `reg-monitor`, is a Claude Managed Agent template in Anthropic's claude-for-legal repository on GitHub. It carries out four steps. It checks regulatory feeds on a schedule, filters what it finds by the materiality threshold that the deploying team has configured, runs a quick gap check against the team's policy library for items rated always material, and writes a digest. Like the other templates in that repository, it is a cookbook meant to be adapted to a team's own systems, not a finished product.